**Glossary: four ways a Claude API agent keeps its context under control**

**Context editing.** A server-side edit that clears old tool uses or thinking from the conversation. Its purpose is to free room in the context window. It is a poor choice for saving money, because each clearing pass rewrites the cached conversation and so works against prompt caching. In the run measured for Anthropic's platform docs, it cost more than it saved.

**Compaction.** A server-side edit that summarizes the conversation and continues from the summary. It comes in an on-demand form and a token-threshold form. Where a platform offers the on-demand form, Anthropic's docs prefer it; the Compaction documentation gives current status and platforms. Savings depend on session length: roughly a third of the bill on the long run measured for the platform docs, and nothing on the short run. These figures are directional, not guarantees. The summarization call is billed like any other request and appears under `usage.iterations`.

**Client-side pruning.** The application collapses bulky tool results into one-line extracts when a phase of work completes. Doing so rewrites earlier turns. Some Claude models run a preserved-thinking check, which compares the conversation as sent, and on those models a prune invalidates every thinking block after the edit. The preserved-thinking migration guide lists this as having no workaround. The Preserved thinking documentation names the affected models.

**Subagent.** A nested agent loop that handles one self-contained, bulky step. Heavy tool results stay inside the nested loop, and the parent receives a single line. A subagent may run on a cheaper model. It should be skipped when the model making the decision needs the intermediate context to judge well.